The `system` text of the sample contract-review agent in Claude Managed Agents (beta), which runs on `claude-opus-5-6` with dynamic workflows enabled, defines both sides of one decision:

```text
You review contracts. When you're asked to review more than a few contracts, start a workflow run that reads them in parallel and combines the findings. Review one or two contracts yourself, without a run.
```

Its second sentence names when to start a workflow run, a background execution of many agents in phases. Its third names when to work alone. Workflows need the `multiagent_20261001` type, which Amazon Bedrock lacks.